**Titan Email plugin: which tools handle scheduling and contacts?**

For the calendar, the Titan Email plugin in the Claude marketplace lists `getCalendarList`, `getBusySlots` and `insertEvent`. It also includes `getCurrentTime` and the contacts tool `lookupContacts`. These belong to Titan MCP, the integration that lets Claude check availability, book meetings and read contacts in a Titan business email account. Claude can create calendar events with invites, and the listing warns that creating events notifies other people, so users should review an event before approving it.